**Cache read discount: one number for all Claude models, or not?**

It depends on the model. A prompt cache read is priced as a share of that model's base input price, and there are three tiers:

- **2.5%:** Claude Fable 5.2, Claude Mythos 5.2, Claude Fable 5.1, Claude Mythos 5.1
- **5%:** Claude Opus 5.6, Claude Opus 5.5, Claude Sonnet 5.6, Claude Sonnet 5.5
- **10%:** the rate outside those exceptions, including Claude Opus 4.8

For Claude Opus 4.8, 10% of the $5 base input price gives $0.50 per million tokens. Applying the same method elsewhere, 5% of Claude Opus 5.6's $4 input price is $0.20 per million tokens, and 5% of Claude Sonnet 5.6's $2 is $0.10.